Content that might be wrong, delivered to recipients who cannot verify it, is the combination that Anthropic's claude-for-legal regulatory-legal plugin refuses to let through unreviewed. The plugin's footer itself says its output may be wrong, and owners receiving a Slack message have no means of checking it. On that reasoning, sending automatically without confirmation is described as the plugin's most irreversible action. The argument appears in the gap-surfacer skill as the justification for confirming every Slack send with the user.